Asserting the served model means that a `/claude-api build-eval` runner fails an attempt loudly when the response's `model` is not the one requested. One difference is tolerated: documented resolution of an alias to its snapshot. Any other substitution, such as a provider fallback or a capacity reroute, invalidates the comparison that the eval of the Claude app is meant to make. The assertion has a limit, because a silent fallback may not appear in response fields at all. Where the provider exposes usage or billing records, the aggregate should be cross-checked against them.